Two nested loops are the usual shape of code that processes Claude's responses incrementally during automated tool use. The outer loop advances once per turn, meaning once per API call, and receives a stream object. The inner loop walks through that object's events, so the application can act on a response piece by piece. This structure comes from enabling streaming on the tool runner, a beta feature of the Claude SDKs that handles the agentic loop. It is unavailable in PHP for now, and Rust lacks the runner altogether.

```typescript
for await (const messageStream of runner) {
  for await (const event of messageStream) {
    console.log("event:", event);
  }
}
```